# Scenario: testing a Claude Code mod that handles session messages

Picture a Claude Code mod with a `session.receive` hook. When a message arrives, it reads the session's ID, its messages, the agent list and the prompt, then opens a pane, copies text, raises a notification and replies with `$.session.send`. To test it with `claude plugin test`, register a stub for each answer that Claude Code would give, then fire the event:

```typescript
on('session.receive', ($, e) => ({ text: e.text }))
on('session.send', () => ({ isDelivered: true }))

on('session.id', () => ({ value: 'abc123' }))
on('session.messages', () => ({ value: [{ role: 'assistant', text: 'Done.', toolUses: [] }] }))
on('agent.list', () => ({ value: [] }))
on('prompt.read', () => ({ value: { text: 'draft', cursor: 0 } }))

on('ui.open', () => ({ value: { isPlaced: true } }))
on('ui.copy', () => ({ value: { isCopied: true } }))
on('ui.notify', () => ({ value: { isSent: true, channel: 'terminal_bell' } }))

const text = 'build finished'
await $.session.receive({ origin: { kind: 'peer-send-message' }, text })
```

The first pair returns event results directly. The `session.receive` stub echoes `e.text`, and the `session.send` stub reports delivery. A stub that inspects the recipient should treat `e.to` as a string, which it is even when the mod called `$.session.send` with `{ sessionId }`.

The middle group answers reads, each wrapped in `value`: an ID string for `$.session.id`, an array of messages with `role`, `text` and `toolUses` for `$.session.messages`, an empty array for `$.agent.list`, and text with a `cursor` for `$.prompt.read`.

The last group confirms UI actions with `isPlaced` for `$.ui.open`, `isCopied` for `$.ui.copy`, and `isSent` plus a `channel` for `$.ui.notify`. To see what the notification said, read `e.title` and `e.text` inside the `ui.notify` stub.